To decide whether members join by manual invitation, at their first login, or automatically as the company directory changes, an administrator opens platform.claude.com/settings/identity for Claude Console (the Identity and access settings) or claude.ai/admin-settings/organization for Claude (Organization settings > Organization and access). Those three behaviors match the modes named Invite only, Just-in-time (JIT) and SCIM directory sync, and the choice among them is made in the section called User provisioning.